Connectors that arrive through a Claude Tag channel rule's bundles may fail once the rule moves new sessions in matching Slack channels to a self-hosted environment. For federated connections the limit is firm: they depend on an Anthropic-hosted environment and remain unusable on your runners, proxy or no proxy. For other connectors, there is a component that makes them available to sessions on your runners, as long as it supports them, and that component is the self-hosted Agent Proxy.